Workspace administration and user profile writes land in different CloudTrail classes on Claude Platform on AWS: Management (control-plane) events for the former, Data (data-plane) events for the latter. On `/v1/organizations/workspaces`, `GET` needs the AWS IAM action `ListWorkspaces` and `POST` needs `CreateWorkspace`, while `POST` on `/v1/organizations/workspaces/{id}` needs `UpdateWorkspace`. For profiles, `POST /v1/user_profiles/{id}/enrollment_url` needs `CreateUserProfileEnrollmentUrl`, `POST /v1/user_profiles/{id}` needs `UpdateUserProfile`, and `POST /v1/user_profiles` needs `CreateUserProfile`, each prefixed `aws-external-anthropic`.